# Handover note: our deployment agent leaves Claude Opus 4.8 for Claude Opus 5.5

You are inheriting an agent that calls the Claude Messages API, so here is why its effort setting looks the way it does. Effort (`output_config.effort`) determines how many tokens the model spends.

**The current setup on Claude Opus 4.8**

```json
{
  "model": "claude-opus-4-8",
  "max_tokens": 64000,
  "messages": [{"role": "user", "content": "Roll out the new config to staging."}],
  "output_config": {"effort": "xhigh"}
}
```

Claude Opus 4.8 follows the Claude Opus 4.7 guidance, so agentic and coding work starts at `xhigh`. Our release-notes job, which is not agentic, runs at `high` like most other intelligence-sensitive workloads. We never tried `medium` or `low`, which need eval results showing that quality holds. The 64k limit is the reasonable first value for `xhigh` or `max` on Claude Opus 4.8 and Claude Opus 5, giving room for thinking, subagents and tool calls. It can still be tuned.

**What to do for Claude Opus 5.5**

- Do not reuse `xhigh` untested. Start at `medium` and try several of the five levels on our tasks.
- Check the release-notes job. If it omits `effort` (`Effort` in C# and Go), it falls from `high`, the default on Claude Opus 5 and earlier Opus models, to `medium`.
- Do not try to save money by disabling thinking. Adaptive thinking always runs on Claude Opus 5.5, and `thinking: {"type": "disabled"}` returns a 400 error at all levels. Effort is the primary control over reasoning and cost.
- If testing leads back to `xhigh` or `max`, keep `max_tokens` large. It is a hard limit that thinking and response text share.